Marisol, a backend developer sending her first patch to Anthropic's official Ruby SDK, has a type-check error she can't clear. She could make it disappear by loosening the types, and she wonders whether reviewers will accept that.

The `CLAUDE.md` contributor guide in the anthropic-sdk-ruby repository puts type safety first. It names three shortcuts: downgrading a `# typed:` sigil (the comment that sets a file's Sorbet strictness), widening a signature to `T.anything` or `untyped`, and comparing enum values as bare strings. The guide allows that these are occasionally necessary, but it calls them usually a sign to restructure.

Marisol's better route is the one the guide lists. She narrows by class, keeps the `@param` and `@return` tags and the rbi/rbs types precise, and lets the SDK's converters do the coercion.